# Follow-up questions in a Claude API agent that thinks

An agent on the Claude API keeps its conversation in a `messages` list. When the agent uses thinking (the blocks of reasoning that Claude returns alongside text and tool calls), that list also holds the thinking blocks from every earlier response. A second question therefore needs no new machinery. The program appends another user message to the same list and runs the tool loop it already has.

Consider a Python inventory agent built on Claude Opus 5.6 (`claude-opus-5-6`) with adaptive thinking and one tool, `get_record`, which returns a product or supplier record by ID. The user first asks whether product MUG-7 will sell out before a reorder lands, and Claude fetches MUG-7 and then its supplier, SUP-2. The follow-up is "How about MUG-9? Can both share one order?" An illustrative trace of that turn reads:

```text
> How about MUG-9? Can both share one order?
[tool_use] MUG-9
[thinking] 300 units at 30 a week is 10 weeks. Both come from SUP-2, with a 200-unit minimum.
[text] MUG-9 has about 10 weeks of stock. Both come from SUP-2, so they can share an order.
```

Two things stand out in the trace. There is no second request for SUP-2, since the supplier's record is already in the history from the first turn. And the opening response goes straight to a `tool_use` block with no thinking before it. A loop that checks each block's type and appends the whole response copes with that unchanged.

The history has one firm rule: extend it, and leave existing entries as they are. Preserved thinking binds each thinking block to the content that preceded it.